The Gong connector for Claude Tag gives Claude access to Gong, so that it can pull call summaries and deal context while working in a channel. The access is tied to where the connector applies: Claude can use Gong in any channel where the connector is on. An admin sets it up from Organization settings > Claude Tag > Claude's connectors, and the connection supports go-to-market use cases.